**What happens to my morning report if Claude for Manufacturing can't publish the dashboard?**

You still get it. The plugin's rule is "fall back, never stall": if the artifact publish tools are unavailable in the session, or a call fails, the run completes the old way. It delivers the page in the conversation, its placement line, and one plain sentence saying the dashboard was not updated. The skill also gives the reason in a few words: the tools were not available, the publish was refused, or the record write failed. The example wording in `live-dashboard.md` is:

> *The dashboard was not updated: the artifact tools are not available in this session. Here is today's page; save it over yesterday's.*